**Where should browser code end and protocol code begin?**

Loading a URL or capturing the viewport is browser work. Keeping calls in order, copying `toolset_name` onto results, turning a handler error into an error result and skipping everything after a failure is protocol work for the Claude API. A browser use client can separate the two: the first group lives in member handlers that return result content, and the second lives in a batch processor that dispatches to them. No special outer loop is needed, since the usual agent sampling loop invokes the step once `tools` includes `browser_toolset_20260801`.